At a town council meeting, a city planner has a laptop on the lectern and no mouse. She considered exporting her deck to PDF just to page through it, but Claude Slides, the presentation template for Claude artifacts on all plans, can present without leaving Claude.

She presses Tab until she reaches "Present" in the toolbar, Return to open its menu, and Return on "Present" to start. The Right arrow, Down arrow, Page Down, or Space advances, while the Left arrow, Up arrow, or Page Up goes back. Home and End show the first and last slides. When a councillor asks about slide 4, she presses 4, since keys 1 to 9 jump to that slide if the deck has that many. F turns full screen on or off. Escape ends the presentation and returns focus to "Present."